**No Console login handy, only `kubectl`. Can I pull my MCP tunnel's domain straight from the cluster?**

Yes, provided the chart's setup component created the tunnel during a programmatic-access install. For MCP tunnels on Claude Platform (research preview), that component stores the domain in the `mcp-tunnel` Secret under the key `tunnel-domain`. The command below extracts that key and base64-decodes it:

```bash
kubectl -n mcp-tunnel get secret mcp-tunnel \
  -o jsonpath='{.data.tunnel-domain}' | base64 -d
```

You need this domain to verify the deployment. The URL used in a Managed Agent session or a Messages API request has the form `https://<route>.<your-tunnel-domain>/<path>`, where `<route>` is a key from `gateway.config.routes` and `<path>` is whatever your upstream MCP server serves at.